Twelve suggestions in a bulleted list came back when the developer of a subtitle-translation service on the Claude API asked an agent to review eval failures. None was ready to apply.

The analyzer in eval hill-climbing, a subagent that reads train-split transcripts and proposes each round's change, has a narrower job. It finds the cases doing worst on the target metric, plus a couple doing best for contrast. It names the single behavior that most often costs that metric, perhaps translating idioms word for word. Then it proposes one concrete change as a unified diff. The diff may touch several places, provided every hunk serves that behavior. There is also a permitted non-answer: if even a full fix would land inside the noise floor, the range where score movement is mostly chance, the analyzer says so and proposes no change.